The lowest listed rates on Claude Platform, from $0.10 per million input tokens and from $0.50 per million output tokens, are starting ("from") prices and belong to Claude Haiku 5.5. Going up the scale, $2 input with $10 output is Claude Sonnet 5.6, and $4 input with $20 output is Claude Opus 5.6. The highest pair, $8 input with $40 output per million tokens, identifies Claude Fable 5.2.